**Q: During a rollback plus database restore of self-hosted Claude Managed Agents, the old release's config says one retention value, and the current one says `0`. Which do I write down?**

Possibly neither. The old release's files can lack the setting or hold an older value, so read `CMA_SANDBOX_WORKSPACE_KEEP` from the newer release's `.env`. On Kubernetes, look up `dispatcher.retentionDays` for each release of the sandbox chart:

```
helm get values <release> --namespace <namespace>
```

If the `0` you see there is temporary, set for a pause, a rollback or a restore, note the value from before it was set. When you can't find the value, note `0`, unless you are sure that nobody ever set one. The noted value is what you put back later, after running with `0` through the restore.